Clerk has a plugin listing in the Claude marketplace, found at claude.com/marketplace/plugins/clerk. The listing carries the tagline "Add authentication, organizations, and billing". Its main offer is that developers can add Clerk authentication to their app directly through Claude. The page includes an "Add to Claude" link, which opens in a new tab.